The Helm setup and the Docker Compose setup are the two routes for building the tunnel that replaces a compromised one in Claude Enterprise. Before either, rebuild or replace any cluster or host that could be compromised. The new MCP tunnel gets new tokens and a new certificate authority (CA), and its connectors are added again. The Owner and the engineer who runs the stack share this work.